"Characters divided by four" is the rule of thumb inside a Rust tool that feeds town council minutes to Claude for a local newspaper. The editor asks for a real figure for how large each request is, and the developer dreads building every request twice.

The Claude API can count tokens, and Anthropic's Rust SDK (in beta) derives the counting request from params that already exist. `MessageCountTokensParams::from(&params)` performs the conversion, and `count_tokens` on `client.messages()` takes the result:

```rust
let params = MessageCreateParams::new(
    "claude-opus-5-6",
    [MessageParam::user("Summarize these council minutes: ...")],
    16000,
);
let count = client
    .messages()
    .count_tokens(MessageCountTokensParams::from(&params))
    .await?;
```

Because the conversion borrows `params`, the same value remains available for `client.messages().create(&params)` once the developer has seen the count. The `client` is the usual one from `Client::from_env()?`.